**Q: We run Claude Code on Amazon Bedrock. I remember `Input is too long for requested model.` being a dead end where even `/compact` failed. Still true?**

Only on versions before v2.1.217. `Input is too long for requested model.` is Amazon Bedrock's wording for a conversation that exceeds the model's context window. Before v2.1.217, Claude Code didn't recognize that wording, so auto-compact (automatic summarizing of older turns) never triggered on it, and running `/compact` failed with the same error.

From v2.1.217 on, Claude Code handles the Bedrock message exactly as it handles `Prompt is too long`. The usual recovery applies: `/compact` to summarize earlier turns and free space, or `/clear` to begin a fresh conversation.